Traffic runs in two directions when a backend both manages Zoom resources and reacts to Zoom events. Outbound, the backend asks for a Server-to-Server (S2S) access token at periodic intervals and then creates or updates resources through REST API endpoints. Inbound, Zoom calls the backend's webhook endpoint when meeting, webinar, recording or similar events occur, after which the handler checks authenticity and puts asynchronous work on a queue. These four steps, in that order, make up the architecture in "Server-to-Server OAuth With Webhooks," a guide in the partner-built Zoom plugin of Anthropic's knowledge-work-plugins repository.